# Exercises: deadlines in a Claude Platform OAuth billing flow

These problems concern a `billing:attribution` connection, through which an app bills a customer's Claude organization for Claude API requests that the customer directs. The customer also approves `offline_access`, so the app gets a refresh token. Claude Platform OAuth is a Beta Service, so these values can change, and it might not be suitable for production use.

**1.** The pushed authorization request (PAR) endpoint returns a `request_uri` at 09:00. The browser first uses it at 09:14. Does it work?

*No. A `request_uri` lasts 10 minutes and can be used once, so it expired at 09:10.*

**2.** An authorization code is issued at 09:30, and a queue delays the exchange until 09:37. What happens?

*The exchange fails. Codes are valid for 5 minutes, and they're single use as well.*

**3.** A token response has `expires_in` of `1800`, but the app hard-codes one hour. Which is right?

*The response. An access token lives up to 1 hour, and `expires_in` gives the real figure: 30 minutes here.*

**4.** The app has refreshed regularly for eleven months since the code exchange. How long can the newest refresh token last?

*About one more month at most. The limit is up to 1 year from the code exchange, and no refresh extends it. `refresh_token_expires_in` reports the remaining seconds.*

**5.** At 10:00:00 a refresh succeeds and returns a new `refresh_token`. At 10:02:00 a second worker sends the old one. What is lost?

*The connection's tokens, including the current access token. Each refresh token works once, and resending a replaced one more than 30 seconds later triggers revocation.*